So that the sponsor can monitor and audit, and local and regulatory authorities can inspect, an investigational site grants direct access to all trial-related sites, source data and documents, and reports. Monitors, working from written Standard Operating Procedures, check that the trial complies with its protocol, with ICH GCP (International Conference on Harmonisation Good Clinical Practice) and with applicable regulatory requirements, for example Good Laboratory Practices and Good Manufacturing Practices. Both commitments appear as customizable example text in Section 10.1.8 of the NIH/FDA protocol template bundled with the clinical-trial-protocol skill in the anthropics/healthcare GitHub repository.